# Method names and arguments in a Claude browser driver

A team making a tool that fills in event registration forms with Claude follows camelCase everywhere in its TypeScript code. While writing the class that controls the browser, a developer starts typing `leftClick(input)` and wonders what the signature should be.

In the beta browser toolset of the Anthropic Python and TypeScript SDKs, each browser action is a member method on a `BetaAbstractBrowserToolset20260801` subclass. Members such as `navigate`, `screenshot` and `left_click` take two arguments in a fixed order: a `BetaToolsetCallContext`, then the typed input for that member. TypeScript declares them `protected override async` and keeps the snake_case spelling, so the name is `left_click`.

```typescript
protected override async left_click(
  ctx: BetaToolsetCallContext,
  input: BetaBrowserLeftClickInput
): Promise<void> {
  await this.backend.click(input.target, input.tab_id);
}
```

Here `backend` is the team's own browser automation wrapper. The Python signature has the same order: `def left_click(self, context: BetaToolsetCallContext, input: BetaBrowserLeftClickInput) -> None`.